**Q: I've got the pieces of my MCP setup built, but I'm fuzzy on the order of events. What happens between a user's question and Claude's answer?**

For an application that uses its own Model Context Protocol (MCP) client, the component that communicates with the MCP server, the Claude Academy course "Building with the Claude API" describes five steps:

1. The application code uses the MCP client to get the available tools.
2. The tools are sent to Claude along with the user's question.
3. Claude decides to use a tool.
4. The application code uses the MCP client to execute that tool.
5. The result is sent back to Claude, which then responds to the user.

The client is involved twice, first to list the tools and later to run the one that Claude chose.